**Q: Where do I go to kill the old key for our Claude Code self-hosted Agent Proxy? And I assume I have to bounce the service on the VM afterward so it picks up the new one?**

Revoke it in **Organization settings > Cloud environments**, at https://claude.ai/admin-settings/cloud-environments.

A restart normally isn't needed. In a planned replacement on a VM, where the new Agent Proxy key is already in the key file and the `API:` line of `claude self-hosted-agent-proxy doctor` has passed, the proxy normally switches to the new key by itself once the old one is revoked. Its readiness endpoint, `/readyz`, can answer 503 briefly during the switch, so check that it settles on `200`.

The case that calls for a restart is an old key that was already wrong, expired, or revoked when you saved the new one.